**Why did my agent skip some messages?**

Priya runs a support agent that reacts to new Slack messages. After a long outage it resumed at a later point than the one it had saved, and she wants to know how her code can tell that this happened.

Her client uses the Model Context Protocol (MCP) Events extension (SEP-3415, created 2026-10-05, status Final), which lets a client subscribe to upstream happenings and resume from a cursor, an opaque position in the event stream. The single signal for skipped events is `truncated: true`: the server began delivery later than the cursor she supplied.

The flag does not say why. Her cursor may have fallen outside the upstream's retention window, the floor set by `maxAgeMs` (an optional limit on replay age, in milliseconds) may have passed it, or the server may have applied its own replay ceiling. All three causes look identical on the wire.